**Q: Before I run `/ai-governance-legal:matter-workspace new <slug>` for the first time, what information should I have ready?**

The command runs a short intake interview covering seven items. It belongs to the matter-workspace skill of the ai-governance-legal plugin in Anthropic's claude-for-legal repository. The interview asks for the client, meaning the party you represent, or the internal business unit if you are in-house. It asks for the counterparty, and there may be more than one. Next come the matter type and the confidentiality level. You then give the key facts in 2–5 sentences: what the matter is about, who the stakeholders are and what is at stake. It also collects matter-specific overrides to the practice playbook, such as "client requires 24-month LoL cap not 12". The last item is the slugs of any related matters.